**Q: I keep mixing up the two sub-transaction IDs when assigning lots in TRES Finance. Which is the sale and which is the purchase?**

In the `setSpecIdRules` mutation, used by the tres-cost-basis skill of the TRES Finance plugin for Claude Code, `subTransactionId` is the outflow (disposal) sub-transaction. Inside each rule, `disposedLotSubTransactionId` is the inflow (acquisition) sub-transaction used as the cost lot, `amount` is how much of that lot to dispose, and `priority` is the processing order, with 1 going first. Here disposal 12345 takes 1.5 from lot 67890 and then 0.5 from lot 67891:

```json
{
  "subTransactionId": "12345",
  "specIdRules": [
    {
      "disposedLotSubTransactionId": "67890",
      "amount": 1.5,
      "priority": 1
    },
    {
      "disposedLotSubTransactionId": "67891",
      "amount": 0.5,
      "priority": 2
    }
  ]
}
```